**Silencing OpenTelemetry for a Ruby script's Claude API client**

While debugging other parts of a program, a developer may print spans to the console and want the Claude API client to stay out of that output. The Anthropic Ruby SDK switches OpenTelemetry tracing off for a client when the client is constructed with a plain boolean in the slot that otherwise holds a hash of tracing settings.

```ruby
quiet_client = Anthropic::Client.new(open_telemetry: false)
```

That slot is the `open_telemetry:` option of `Anthropic::Client.new`, and the value that disables tracing is `false`.